**Attribution line (Claude Tag)**

The attribution line appears under every Slack message that Claude Tag posts outside the conversation where it was asked, and it names where the message came from. For a request made in a thread, the line links back to that thread and names whoever last addressed Claude there, as in "Sent by Claude in #team-eng on behalf of @jordan". For a request made in a DM, it names the person who approved the post, as in "Sent by Claude, approved by @jordan".